**Splitting work among copies of one Managed Agents agent with Terraform**

A Claude Managed Agents agent can hand tasks to copies of itself, and in the Anthropic Terraform provider the entry that permits this carries no ID: write `{ self = {} }`. Handing tasks to a different agent calls for naming it, with an `id` and a `version` nested under an `agent` key, as in `{ agent = { id = ..., version = ... } }`. That naming shape is the same in `subagents.enabled.predefined_agents` and in `workflows.enabled.predefined_agents`, both of which belong to the `multiagent_20261001` type of the `multiagent` argument.

```hcl
subagents = { enabled = { predefined_agents = [{ self = {} }] } }
```